To keep an inventory agent moving, a used-bookstore chain's developer wrote a loop that replies "continue" every time the agent stops before all the listings are priced. She wants a fix in the prompt instead.

For Claude Fable 5.1 on complex asynchronous work, the recommended fix is two system prompt additions. The autonomy block tells the model not to ask about work already requested and to carry out the next steps it has stated. It begins:

```text
You are operating autonomously. The user is not watching in real time and cannot answer questions mid-task, so asking 'Want me to…?' or 'Shall I…?' will block the work.
```

The second block, headed `# Delivering work`, defines the user's request as the scope of the deliverable. The two mitigate early stopping together, so she should apply both. If the prompt has to stay short, the autonomy block is the one to keep, since it retains most of the effect alone.